**Giving a Managed Agent an MCP server: two entries, 20 servers at most**

Twenty is the most MCP servers that a single agent can have in Claude Managed Agents, and each of them takes two matching entries in the agent's configuration. One is a tool entry, `mcp_toolset`, which points at the server through `mcp_server_name`. The other is the server's own declaration, which gives its name and address in this shape:

```
mcp_servers:[{type:"url", name, url}]
```

Every declared server needs its toolset entry, and every toolset entry needs a declared server behind it.